**How to check that Claude Code is reading your AGENTS.md**

Claude Code can take a project's instructions from AGENTS.md when the project lacks a CLAUDE.md. Both are files in which a project keeps instructions for coding tools. These steps confirm that the fallback applies to your project.

1. **Look for CLAUDE.md.** The fallback is defined for projects that have no CLAUDE.md. In that case Claude Code uses AGENTS.md instead, and the existing file works as it is.

2. **Compare your version with the requirement.** There are two thresholds, and the one that applies depends on your setup.

   | Setup | Minimum Claude Code version |
   |---|---|
   | General requirement | 2.1.277 |
   | Some setups, such as on Amazon Bedrock or with telemetry off | 2.1.281 |

   Bedrock and disabled telemetry are examples of setups that need the higher version, so they shouldn't be treated as a complete list.

3. **Open the project and read the terminal.** With AGENTS.md present and CLAUDE.md absent, Claude Code prints this message and then proceeds to a normal turn:

   ```
   no CLAUDE.md found; AGENTS.md loaded
   ```

4. **Adjust the behavior if you want something different.** The setting is in Claude Code's `/config`, under Project instructions:

   ```
   /config
   ```

   That entry is where the reading of AGENTS.md in a project without CLAUDE.md can be changed.